**Q: Caption format for figures and tables in initiating-coverage reports?**

A: The quality checklist of the initiating-coverage skill, part of the equity-research plugin in anthropics/financial-services, requires two lines for every figure in the initiation report. A caption sits above the figure and a source line sits below it, in these forms:

```
Figure X - [Company] [Descriptive Title]
Source: [Specific sources with dates]
```

Figures are numbered sequentially (Figure 1, 2, 3 and onward) with no gaps. Tables have their own two requirements: each one needs a header row with shading and a source line at the bottom.